**Taking a custom connector away from a whole organization**

Removing a remote Model Context Protocol (MCP) custom connector for all members of a Claude organization falls to Owners and Primary Owners on Team and Enterprise plans. Enterprise plans extend it to anyone whose custom role includes Manage access to Libraries. They go to Organization settings > Connectors, open the three-dot menu on that connector's row, and pick the option that removes it for everyone, labeled something like "Remove from your organization" or "Remove from your team."